**Session isolation and network egress on worker hosts**

Session isolation and network egress control are operator duties in a Claude Managed Agents (beta) self-hosted sandbox, and the operator is you. Isolation means keeping sessions separated from each other on the worker hosts, the machines where your worker program carries out bash and file tool calls. Egress control means governing outbound traffic through your own network policy. A cloud environment handles these differently: Anthropic gives each session its own fresh container, and you set network rules on the environment.